**So in the Sentry autofix quickstart the agent can't choose which repo its PR goes to, and the logs leave out tool arguments. Do I have that right?**

Yes on both points, under the design rules in the quickstart's `CLAUDE.md`. Host-side tools, such as `open_pull_request`, are answered by the Node server that starts each Claude Managed Agents session. They decide the repository, the base branch and the issue link themselves, and they must never take those values from tool input.

On logging, the rule is to record tool names and never tool inputs. The stated reason is that inputs are derived from production error data. Anyone editing the host code is expected to keep both rules intact.